Collecting security control results from every linked organization is a loop on Claude Platform, because a Security posture request to the Compliance API reads one organization at a time:

```bash
for org in $ORG_UUIDS; do
  curl --fail-with-body -sS \
    "https://api.anthropic.com/v1/compliance/organizations/$org/security_posture" \
    -H "x-api-key: $ANTHROPIC_COMPLIANCE_ACCESS_KEY" \
    -H "anthropic-version: 2026-10-21"
done
```

Here `ORG_UUIDS` holds the organizations' `uuid` values. A single-organization key cannot drive the whole loop, since it may name only its own organization. The credential that can name each of them is a Compliance Access Key for the parent organization.